Keep calling an organization even after the Compliance API's Security posture endpoint has gone quiet for it, because a later 200 is the signal to reopen its records. In the meantime, its unresolved mismatches and its placeholders, the stand-in records of the daily check, are resolved without review, whatever caused the change. This handling applies to an organization that once returned a 200 and then returns a 404 on several runs in a row.